**What to install before sandboxing Claude's shell commands**

A Mac needs no extra software, but a Linux or WSL2 computer needs two packages, `bubblewrap` and `socat`, before Claude Code can sandbox shell commands. Ubuntu computers may additionally require an AppArmor profile for bubblewrap, so administrators should check for that. Native Windows can't sandbox commands at all, and WSL2 is the only way to get the feature on a Windows computer. These are the prerequisites of Claude Code's Bash sandboxing.